Out of habit, a developer ends every daily report at one second before midnight. While reviewing his Claude spending script, a colleague asks whether each day's final second goes missing.

On the Claude API's beta Get Cost By Dimension endpoint, `GET /v1/organizations/analytics/cost`, it doesn't. A `starting_at` or `ending_at` value in the last second of a minute, such as 23:59:59, counts as the start of the next minute. These two values therefore mark the same boundary:

```
ending_at=2026-06-10T23:59:59Z
ending_at=2026-06-11T00:00:00Z
```

The rule applies to the start of the range too: `starting_at=2026-06-10T23:59:59Z` begins the range at midnight on June 11. Because `starting_at` is inclusive and `ending_at` is exclusive, he can write midnight directly and let one day's `ending_at` serve as the next day's `starting_at`.